**`skill_id`, `latest_version_id` and `created_at` after a skill upload**

`skill_id`, `latest_version_id` and `created_at` are fields in the dictionary returned by `create_skill`, the Python helper that wraps `client.skills.create` in the Claude Cookbook custom skills tutorial (October 15, 2025). The skill ID is stored in a variable because later Messages requests reference the skill by it. `latest_version_id` is printed as the version, and the financial example also prints `created_at`, to confirm that the upload worked.

```python
if result["success"]:
    financial_skill_id = result["skill_id"]
    print(f" Skill ID: {financial_skill_id}")
    print(f" Version: {result['latest_version_id']}")
    print(f" Created: {result['created_at']}")
```